**Q: After updating Claude Code, the sandbox no longer lets commands write to a folder that's in my `allowWrite` list. The entry looks fine to me. What should I check?**

Look for a space at the end of the path. Claude Code 2.1.349 (December 16, 2026) changed how sandbox paths that end in a space are handled on macOS, Linux and WSL. After the change, `allowRead` and `allowWrite`, the sandbox settings that open paths for reading and writing, opened only that exact name. An entry such as `"build "` therefore matches a name ending in a space, not `"build"`. Go through both `allowRead` and `allowWrite` and remove any stray trailing spaces from the paths.